Claude tells users of a parking-garage occupancy app that it couldn't run the analysis, yet the app's failure log is empty. The logger never looks inside the response's blocks, and that is where the code execution tool reports its errors: in the `content` of the tool result block.

```json
{
  "type": "bash_code_execution_tool_result",
  "tool_use_id": "srvtoolu_01VfmxgZ46TiHbmXgy928hQR",
  "content": {
    "type": "bash_code_execution_tool_result_error",
    "error_code": "unavailable"
  }
}
```

This example means that the tool is temporarily unavailable. An `error_code` of `too_many_requests` means the rate limit for tool usage was exceeded, and `invalid_tool_input` means the tool received invalid parameters. All three codes can come from the text editor sub-tool as well as from bash. The fix is to inspect each tool result block and log any `error_code` found there.